A chief technology officer at a regional insurer had board approval to replace several aging programs and was ready to hand the job straight to her strongest engineers. Chapter 07 of Anthropic's guide The Code Modernization Playbook, titled "Getting started with code modernization," would ask her to take another step first. It says successful modernization demands more than technical skill: it also takes strategic planning and an honest assessment of what the organization is capable of. Before launching a transformation, the organization must understand three things, namely its current state, the resources it has available and the roadblocks it might meet. The playbook's reason is that this groundwork helps the effort deliver meaningful business value instead of piling up additional technical debt.